**Q: Could someone paste a complete terminal command for deleting a Managed Agents session? I have an Anthropic API key and I'm not going through any cloud provider.**

Set `SESSION_ID` and `ANTHROPIC_API_KEY` in your shell, then call the beta Delete Session endpoint on the Claude API:

```bash
curl https://api.anthropic.com/v1/sessions/$SESSION_ID \
    -X DELETE \
    -H 'anthropic-version: 2026-10-21' \
    -H 'anthropic-beta: managed-agents-2026-04-01' \
    -H "Authorization: Bearer $ANTHROPIC_API_KEY"
```

The `Authorization` line uses double quotes so the shell expands your key, which is sent as a bearer token. The session is deleted permanently, and a 200 response comes back with `"type": "session_deleted"` and the removed session's ID in `session_id`.